**Our SIEM already ingests the Activity Feed. Why would I also compare it against the Security posture endpoint?**

*We pull Compliance API activities continuously, so I assumed our store was complete.*

Continuous ingestion doesn't guarantee that. The Compliance API's Activity Feed can deliver an attestation activity late, while the Security posture endpoint returns current results and keeps no history. Either one can therefore show a change that the other lacks. Comparing the two once a day, stored attestation activities against the endpoint's current results, reveals what your security information and event management (SIEM) store is missing.

The check is only useful if you keep stored events. Teams that just report current results from the endpoint can skip it.